A new events coordinator has joined a company with many existing decks, templates and images, and she doesn't know where anything is. Before asking for a sponsor presentation in a chat with Claude, she wants to know what kinds of things the slide connector is able to look for.

The connector is Beautiful.ai MCP, listed in the Claude marketplace for building and editing presentations. Its search tools all start with `find_`, and there are six:

- `find_image_asset`
- `find_presentation_templates`
- `find_presentations`
- `find_shared_slides`
- `find_team_slide_templates`
- `find_workspace_users`

The names indicate the targets: image assets, presentation templates, presentations, shared slides, team slide templates and workspace users. That range fits the listing's description of a connector that works on decks a user already has and adds images from Team Assets.